**Q: For ages I've slipped app instructions into the user turn inside `<system-reminder>` tags. It caches fine. Is there any reason to change?**

The reason is prompt injection. Your `<system-reminder>` block is ordinary text, and text inside user or tool content can be forged by anything able to write to user-visible input.

The Claude API's mid-conversation system message, `{"role": "system", "content": "..."}` appended to `messages[]`, is the injection-safe replacement. That role is the operator's channel and can't be spoofed. You give up nothing on prompt caching, since the two approaches have the same caching profile.

Switch where the model and platform support it, for example on Claude Fable 5.1, which needs no beta header. Claude Sonnet 5 doesn't have the feature.